A batch of 15 simultaneous calls can draw rate limit errors from the Claude API even when the organization's limit is 60 requests per minute (RPM), because that rate might be enforced as 1 request per second. Capacity flows back steadily until it reaches the maximum limit; it is not restored at fixed reset times. The method behind this continuous refill is the token bucket algorithm.